Access Transparency follows a different set of rules when you offer Enterprise Frontier Safeguards (EFS) to your own customers. The feature records when someone at Anthropic views your data, and EFS lets an organization bring its own storage and do its own review. The different rules hold on Claude Platform, Claude Models on Google Cloud (Anthropic managed), and Claude Platform on AWS. Their scope is narrow: they apply only in the organization that carries your customers' traffic.